Threads in a redesigned Claude project (beta on Team and Enterprise plans) are the separate pieces of work that Claude creates within the project. Every new thread begins with the project's instructions. Cloud threads additionally draw on the project's memory, which means they already know what the user has decided, and they continue working after the user closes their laptop.